`AnthropicClientAsync`, `AnthropicClient` and their implementation classes are not tied to OkHttp in the Anthropic Java SDK. All of them can work with any HTTP client, and they are exposed by `anthropic-java-core`, the artifact with the core SDK logic. The SDK is split into three artifacts: `anthropic-java-core`, `anthropic-java-client-okhttp` and `anthropic-java`. Because of that structure, a developer can replace the default HTTP client and avoid pulling in unnecessary dependencies.